**Q: I administer Claude Code for our company and have contracted rates in place already. Haiku 5.5 has separate rates for long prompts, though. Where do those go?**

They go in a nested `longPrompt` object inside Haiku 5.5's row under `overrides` in `modelPricing`, the managed setting that reports spend at your organization's rates. The `longPrompt` object contains these fields:

- `abovePromptTokens: 100000`
- `input`
- `output`
- `cacheRead`
- `cacheWrite5m`
- `cacheWrite1h`

It sits beside the row's regular rates, which the row still needs. Support for `longPrompt` requires Claude Code v2.1.334 or later, so check the versions your developers run. As with the rest of `modelPricing`, Claude Code ignores the key in user, project, and local settings and in `--settings`.